**The `type` field of `BetaManagedAgentsDeletedMemoryStore`**

`type` is one of the fields of `BetaManagedAgentsDeletedMemoryStore`, the confirmation object that the Claude API sends back when a memory store is deleted with the beta endpoint `DELETE /v1/memory_stores/{memory_store_id}`. Its value is the string `"memory_store_deleted"`. The field sits beside `memory_store_id` and the deprecated `id` in the same object.

```json
"type": "memory_store_deleted"
```